**Q: I manage a mobile team and want hard numbers. How much quicker did etoro's bug fixing get with AI?**

etoro puts it at 19 times faster: 2.5 hours against 48 hours. The company also says that the most requested fixes reach users' phones in one to five days. Both figures are etoro's own, reported in Anthropic's customer case study on the trading platform's 2026 work with Claude. They describe a process with AI at its center, including AutoFix, which resolves bugs in etoro's new mobile app unattended, and AutoBuilder, which turns a Jira ticket into a shipped feature. The one-to-five-day range covers the most requested fixes specifically.